If brief advice is enough for a task, long responses from the advisor model add waiting time and output token cost. Since June 2, 2026, the Claude API has let developers limit how much the advisor model writes in each call. The limit belongs on the definition of the advisor tool within the request's list of tools, and the parameter to set there is `max_tokens`, addressed as `tools[].max_tokens`.